# Decision Guide: When Does the Botanical Garden Theme Fit?

Botanical Garden is a theme in the theme-factory skill, part of Anthropic's anthropics/skills repository on GitHub. Its definition lives at `skills/theme-factory/themes/botanical-garden.md`. Three questions help in checking whether it suits a piece of work.

**Is the subject on the theme's own list?** The theme-factory skill names five uses under the heading "Best Used For":

- garden centers
- food presentations
- farm-to-table content
- botanical brands
- natural products

A presentation about any of these five subjects matches what the skill recommends Botanical Garden for. Two of the entries, food presentations and farm-to-table content, concern food. The others cover garden centers, botanical brands and natural products.

**Does the intended mood match the description?** The theme file calls Botanical Garden fresh and organic. It says the colors are vibrant and garden-inspired, and that they are meant for lively presentations. Someone who wants a lively, garden-inspired look is asking for what the theme describes itself as offering.

**Is the type pairing acceptable?** Botanical Garden specifies one font for headers and another for body text:

```
- **Headers**: DejaVu Serif Bold
- **Body Text**: DejaVu Sans
```

Choosing the theme as written means that headings appear in DejaVu Serif Bold while paragraphs appear in DejaVu Sans.

When the subject is among the five listed uses, the desired tone is fresh and lively, and serif headers over sans body text are welcome, the work lines up with Botanical Garden on all three points.